**Q: I've shipped plenty of Android apps with ProGuard or R8 enabled. If I add the rules Zoom provides, the Zoom SDK should be safe with them, shouldn't it?**

Don't count on it. The SDK Size Optimization guide in the Zoom plugin of Anthropic's knowledge-work-plugins repository warns that ProGuard/R8 is not fully supported with the Zoom SDK. It says ProGuard/R8 causes crashes even with Zoom's provided rules, and that users report runtime crashes. Its advice is blunt: "Use at your own risk." The guide places ProGuard/R8 among the approaches that do not work for reducing size, and names ABI filtering, such as `abiFilters 'arm64-v8a'` in the app module's `build.gradle`, as Zoom's primary recommendation for a smaller APK.